# Test plan: an Admin API client across single sign-on setups

This plan covers a client that manages members of a Claude Enterprise (claude.ai) organization through the Admin API. It uses an Enterprise Admin API key with `read:members` and `write:members`. Results vary with what the organization's identity provider controls, so each case names its setup.

**Case 1: read members.** Run this Python SDK lookup under any setup and expect success, because single sign-on never blocks reads.

```python
client = anthropic.Anthropic()

users = client.organization.users.list(email="departing@example.com")

for user in users:
    print(f"{user.id}: {user.email} ({user.role})")
```

**Case 2: create an invite.** Expect 400 where the identity provider provisions users automatically. Both JIT and SCIM count.

**Case 3: update a role.** Expect 400 under advanced SSO or advanced SCIM provisioning, where the identity provider manages roles.

**Case 4: remove a member.** Expect 400 from `DELETE /v1/organizations/users/{user_id}` under SCIM provisioning, where the identity provider manages membership.

**Case 5: role choices.** Check that the client offers just `user` and `managed`, for invites and for role updates. It must not offer owner or membership admin, which are assigned in claude.ai organization settings.

**Case 6: sign out everywhere (beta).** `POST /v1/organizations/users/{user_id}/sign_out` works in every single sign-on mode. It should end the member's sign-in sessions, trusted devices, and OAuth tokens for the organization. Then have the test member sign in again and expect that to work immediately. The client must not label this action as blocking access.